Plugins is the name that an item in Claude's sidebar took on when Anthropic introduced the single Plugins page. That item had been called Customize. The Claude changelog states the change in these words: "Customize in the sidebar becomes Plugins." The renaming came together with the replacement of the separate Skills, Connectors, and Plugins tabs by one page.